**Quick list, please: Claude Console pages that IAM action checks never see on Claude Platform on AWS.**

Five items avoid the AWS gateway, the path where IAM actions are checked, completely: the **Usage**, **Cost**, **Logs**, and **Spend limits** pages, and the **HIPAA compliance** card. Their requests reach Anthropic directly.

Three more pages bypass the checks apart from one element each:

- **Rate limits**, except the **Request higher limits** button
- **Agents overview**, except the list of agents
- **Compliance**, except the **Compliance API** toggle

Those three elements do travel through the gateway, so IAM actions apply to them. Console roles are a separate control and still matter: **Logs**, **Compliance**, and the **HIPAA compliance** card each need the Admin role.